Claude Code v2.1.260 marks a change in how `/rewind` treats missing backups. In versions before it, a code restore silently skipped any file whose backup was missing, and the rewind appeared to succeed. From v2.1.260 on, a restore that fails on at least one file and restores none reports the error `No files were restored`, with the cause given as `backup missing, or the file could not be updated`.